**The `third-party` row in plugin usage results**

`third-party` is a `plugin_name` value that can appear in responses from `GET /v1/organizations/analytics/plugins`, the Claude API's beta Get Plugin Usage endpoint. It does not identify a single plugin. The row is an aggregate bucket holding plugin activity, from any surface, that the reporting client sent without a plugin name. Because the deciding factor is the missing name, an organization's own plugins can show up in two places: their own named rows and this bucket.